**Why a longer period does not bring transcripts back**

Expired local session content stays gone from the Compliance API even after a Claude Enterprise organization extends its retention. Storage time for a message from a session on a user's machine is fixed by whichever period applied when the message was captured. Visibility follows a separate rule with immediate effect: the endpoints under `/v1/compliance/apps/sessions/local` withhold any activity older than the period now configured. The organization's custom conversation retention period drives both rules.